A strategy consultant drafting a multi-year plan for a client's online presence wants to know whether menus and fixed pages will still be the norm. Justin Wexler, President of Netomi, the company behind the Agentic Digital Experience product ADX Studio, offered a prediction when asked what a brand's website will look like a few years from now. He thinks the very idea of a website is going to change. For thirty years, he said, the internet has been organized around pages, menus, and journeys that someone designed in advance, and he questioned why every customer should have to navigate the same experience. Wexler imagines something closer to stepping into a video game: a digital world that responds to what the customer is doing, remembers what has happened, and keeps evolving as they explore.